**Which tool permission hides an MCP App, and which doesn't**

Requiring approval for a connector tool and listing its MCP App on Claude's Artifacts page are compatible. A developer hunting for the reason an app is missing can rule out the **Needs approval** permission, since an app can appear there while its global entry point tool (the tool marked so that people can open the app from the page) carries that setting. The permission that does stop the listing is **Blocked**.